When your own application executes a tool for an agent on Claude Managed Agents (beta), such as a `lookup_order` tool that queries your order API, it must act only on permitted calls. With no policy set, calls arrive unchecked, because the default is `always_allow`. Setting `auto` adds server evaluation and is the advised choice. If the effects are irreversible, or an end user's relayed words should not suffice to trigger the tool, require approval with `always_ask`. Tools of this kind are called custom tools.